After three nights of writing file-reading and folder-creating code, an amateur astronomer still has no working observing-log assistant. All he wants is for Claude's notes on telescope settings to land in a folder on his own machine and be there next session.

A finished implementation already exists. The memory tool on the Claude API lets Claude keep files across conversations, and `BetaLocalFilesystemMemoryTool` carries out its operations on the local filesystem. It ships with two SDKs, Python and TypeScript. In Python it is set up like this:

```python
from anthropic.tools import BetaLocalFilesystemMemoryTool

memory = BetaLocalFilesystemMemoryTool(base_path="./memory")
```

His folder-creation step can go too, since the class creates the memory root directory ahead of Claude's first call. The C# and Java SDKs offer helpers for plugging in custom storage (`BetaAbstractMemoryTool` and `BetaMemoryToolHandler`), but the ready-made local version is a Python and TypeScript offering.